**Q: I did the import from the web app and also loaded a zip file from my old machine. Then I removed one of them and a chat vanished, even though it was in both. Can I get it back?**

Yes. In Claude Desktop connected to Claude for Government, a conversation contained in both the Claude for Government Web import and a zip file import is deleted when you remove the older of the two, which is the lower entry under **Import history** on the **Settings > Import & export** page. Run the other import again to restore the conversation. There's one side effect: if the import you rerun is the web app import, your web app projects will then show up twice.